**An Access Transparency event came through with the reason `incident_response`. Are we being investigated for misuse?**

That code doesn't indicate a usage-policy investigation. In Access Transparency, the feature that logs human views of your covered content by Anthropic personnel to the Compliance API Activity Feed, `incident_response` means someone at Anthropic viewed the content while investigating an incident affecting your organization. A view made during a usage-policy or safety investigation carries a different code, `safety_review`.

The event's other fields give you more context: `resource_details.id` identifies the content viewed (it can be null), `accessed_at` records when the access occurred, and `accessor_department` names the Anthropic team that performed it.